A reconciliation job that treats content as alive until it sees a delete event will be wrong in two cases with Anthropic's Compliance API. Chats removed by the organization's retention policy disappear with no matching entry in the Activity Feed, and files removed together with their chat get no entry of their own. The events missing in those cases are `claude_chat_deleted` for the chat and `claude_file_deleted` for the file.